**Incident review: failed summaries during a batch of overnight requests**

*System.* A document summarizer that calls Claude in Microsoft Foundry.

*What happened.* A scheduled job sent a burst of requests, and many came back as `429 Too Many Requests`. On Foundry this status means that the rate limit was exceeded. The job treated each 429 as final and dropped the document.

*Why the safeguard did not fire.* The job was written to slow down when the `anthropic-ratelimit-tokens-remaining` response header fell low. Foundry responses do not carry Anthropic's standard rate limit headers. That covers `anthropic-ratelimit-tokens-limit`, `anthropic-ratelimit-tokens-remaining` and `anthropic-ratelimit-tokens-reset`, plus the limit, remaining and reset headers in the `anthropic-ratelimit-input-tokens-*` and `anthropic-ratelimit-output-tokens-*` families. The check had nothing to read.

*Why diagnosis was slow.* The team kept only three days of logs, so it could not tell whether the burst was unusual. Anthropic recommends logging activity on a rolling basis of at least 30 days, both to understand usage patterns and to investigate problems.

*Actions.*

1. Add retry logic with exponential backoff, meaning that each retry waits longer than the one before.
2. Remove the header check and manage rate limiting through Azure's monitoring tools. Azure Monitor tracks API usage, latency and error rates.
3. Extend logging to 30 days, and use Azure Log Analytics to query and analyze the request/response logs.
4. If normal load still exceeds the limit, request an increase through the Azure portal or Azure support.
5. Use Cost Management to monitor and forecast Claude costs as overnight volume grows.